# How to finish enabling cloud features in Claude Code under the unified HIPAA configuration

The unified HIPAA configuration is an organization setting on Claude Enterprise plans for organizations that have a Business Associate Agreement (BAA) with Anthropic. Applying it doesn't turn on Claude Code cloud sessions, cloud scheduled tasks, or Remote Control. Once an Owner has set the feature toggles and decided on GitHub and network access, these steps remain, in this order.

1. **Grant role permissions.** If the organization uses custom roles, add the permissions at **Organization settings > Roles** so that members holding those roles can use the features. Remote Control takes two permissions: the cloud sessions permission and **Claude Code remote control**. Scheduled tasks have a permission of their own.

2. **Set the Scheduled tasks toggle.** It is at **Organization settings > Capabilities > Automation**. Turn it on if you want cloud scheduled tasks, and otherwise make sure it's off. While it is on, developers' cloud scheduled tasks run even with **Cloud sessions** off. A task that came due while the toggle was off runs once, from seconds to about an hour after you turn it on.

3. **Ask for a task review right away.** If the toggle is on, have developers look through their cloud scheduled tasks and pause or delete any they no longer want. Each developer sees only their own tasks, and only while the toggle is on. On the web, the task list also needs **Cloud sessions** on.

4. **Unblock Remote Control.** Remove `disableRemoteControl` from managed settings if it's set to `true`, as it is in the `settings-hipaa.json` example. If you copied the key into server-managed settings, delete it there too.

5. **Restart.** Ask developers to restart Claude Code so it picks up the changes.